AlloyDB Omni is a plugin in the Claude plugin marketplace, found at claude.com/marketplace/plugins/alloydb-omni. Its listing carries the "Anthropic verified" label. The plugin covers three kinds of work with an AlloyDB Omni database: creating one, connecting to it, and interacting with the database and the data it holds. The listing describes it in one line: "Create, connect, and interact with an AlloyDB Omni database and data."